Turning a Facebook page reference into a full entry in QuickDesign's Spy Brands ad library takes more than an insert. The input has to become a numeric page ID, `facebook_page_id` is checked so the page isn't indexed twice, and a 1-ad probe supplies the canonical name. A category and a kebab-case slug are assigned, the row goes in with `idx=9999` for newest-first sorting, and the first ads are scraped. All of this is handled by the BFF, QuickDesign's backend, in response to `quickdesign spy add`, which gets back `{ success, data: brandRow, suggestedCategory }` plus an initial `ad_count`.